**Federation's "The 1% problem" session: does it argue that a foundation model by itself isn't enough for trade compliance?**

That is how the session's description frames it. For Federation's Code w/ Claude 2026 session "The 1% problem", the description presents trade compliance as a field "where one wrong answer costs millions". It adds that domain expertise there "creates a moat foundation models alone can't cross". The full title makes the same pairing, crediting "domain expertise + Claude" for letting a 2-person team hit #1 on a global classification benchmark. Both the cost of an error and the moat are claims made in the description of the session.